# Troubleshooting: Spend or Visibility has stalled in a Claude Enterprise rollout

**Symptom:** The person holding the Owner role in Claude Enterprise has drafted a rollout plan, but the Spend decision (caps and escalation) or the Visibility decision (measurement and retention) is not getting made.

**Likely cause:** Of the five rollout decisions, these are the two that usually end up with somebody other than the Owner. Spend goes to the person who commits the budget. Visibility goes to the person who answers for data risk.

**Fix when Spend is stuck:** Find someone who can commit budget for this rollout. That might be a finance partner, or the executive whose line item it is. Give them your proposed caps, and give them the usage story that explains those caps. The Owner stays involved alongside them.

**Fix when Visibility is stuck:** Find those who answer for data risk, wherever that responsibility lives in your company. Security, legal and compliance are typical places. They need three inputs from the Owner: the options, a recommendation, and what each option costs to change.

**If nobody fits the description:** Claude Academy's mapping of owners to decisions is a guide to who should be involved, so it does not bind you as a rule would. Where a decision lacks an obvious owner, carry the characteristics (for Spend, the ability to commit budget; for Visibility, accountability for data risk) to whoever runs the function nearest to that decision. The question to put to them is who should grow into the responsibility.